**Copying a playlist out of the chat transcript**

At a community radio station, an agent built on Claude Managed Agents assembles the weekly programming schedule. The current workaround has it print the whole schedule as text, which a script then scrapes from the conversation.

A file is the cleaner route. The developer has the agent save its result in the sandbox directory `/mnt/session/outputs/`, because files written there can be downloaded with the Files API.

To find the files of that particular run, the developer lists files with `scope_id`, which restricts the list to a single session. `scope_id` works under a Managed Agents beta header and counts as a beta Files feature. In the SDKs that means using the beta namespace: in Python, `client.beta.files` with the Managed Agents beta passed in `betas`, rather than the stable `client.files`.